**Q: If the investigation points at bad incoming material, does Claude for Manufacturing automatically blame the supplier?**

Only when material is clearly in the lead. The root-cause-capa skill, part of Anthropic's Claude for Manufacturing plugin in the anthropics/claude-plugins-official repository, ranks candidate root causes. When the leading candidate points at purchased material, it tells Claude to emit a supplier-caused flag following the contract in `shared/contracts/supplier-caused-flag.md`. That flag is the trigger into the plugin's Chain 5 and starts a sourcing action.

A tie for first does not raise the flag. If the material candidate is level with another, Claude is to say so, name the cheapest test that would separate them, and hold the flag until that test has run. The skill's reasoning is that "a supplier claim is commercially serious, and a tie is not a lead."